Personal data can reach Anthropic straight from a consumer, or Anthropic can handle it in the role of a processor for one of its customers. Neither case is left out of the company's explanation of its data handling. A reader interested in the consumer situation and a reader interested in the processor situation are both directed to the same group of materials: Anthropic's Help Center articles, its Privacy Policy, and its Data Processing Addendum.